Charts and diagrams drawn by Claude gained access to external libraries, maps, and fonts on 2026-12-24, when Claude Desktop v20.3155.1 changed them for third-party (3P) deployments. Five sites were named: cdnjs, jsDelivr, unpkg, esm.sh, and Google Fonts. Loading from them depends on the administrator's configuration, which must either list those sites in `allowedEgressHosts` or set `allowedEgressHosts` to `*`.